**Q: Total newcomer, hoping to define my first Claude tool tonight. What must be set up, and will it carry over if we later go through Bedrock or Foundry?**

You need a Claude API key and a working SDK or cURL setup, and some familiarity with how tool use works in general is expected too. As for moving later, defining tools is a stable feature on all of these platforms:

- Claude API
- Claude Platform on AWS
- Amazon Bedrock
- Amazon Bedrock (bedrock-runtime)
- Microsoft Foundry
- Claude Models on Google Cloud (Anthropic managed)
- Claude Models on Google Cloud (Google managed)

Both destinations you mention are covered, with no beta status on either.